**Code review: long-output batch in the Claude Java SDK**

The pull request aims to get very long outputs from the Message Batches API by enabling the `output-300k-2026-03-24` beta. The submitted code is incorrect:

```java
// Incorrect: do not copy
MessageBatch batch = client.beta().messages().batches().create(BatchCreateParams.builder()
    .addRequest(BatchCreateParams.Request.builder()
        .customId("report-1")
        .params(BatchCreateParams.Request.Params.builder()
            .addBeta("output-300k-2026-03-24")
            .model("claude-opus-5-6")
            .maxTokens(300000L)
            .addUserMessage("Draft the annual report")
            .build())
        .build())
    .build());
```

**Comment 1, placement of the beta.** `.addBeta(...)` is called on `Request.Params`, the builder for a single request. Please move it to the outer builder, so that the chain begins `BatchCreateParams.builder().addBeta("output-300k-2026-03-24")`.

**Comment 2, model choice.** The beta raises the batch `max_tokens` cap to 300,000 only on supported models. Claude Opus 5.6 is not among them, and swapping in Claude Sonnet 5.6 would not help, since that model is excluded as well. Either choose a model that supports the beta, or keep `claude-opus-5-6` and drop both the beta and the 300,000 value.

**Comment 3, declared type.** On the beta client path the result classes are prefixed. Declare `batch` as `BetaMessageBatch`. The code that later reads per-request results needs `BetaMessageBatchIndividualResponse` in place of `MessageBatchIndividualResponse`.

**Comment 4, imports.** The diff does not show the import for `BatchCreateParams`. Its name is unchanged on the beta path, so please confirm that it comes from `com.anthropic.models.beta.messages.batches`.

Changes requested.